`managedProjects` is the Claude Desktop managed configuration key labeled Managed projects. It first shipped in v20.10192.0 on 2026-12-29, and its type is an array of objects. Each object has four string fields: `id`, `name`, `description` and `instructions`. The MDM key, used for plist or registry deployment, is `managedProjects`. In JSON, used for local-file or bootstrap remote configuration, it sits under `workspace`:

```json
{
  "workspace": {
    "managedProjects": [
      {
        "id": "<string>",
        "name": "<string>",
        "description": "<string>",
        "instructions": "<string>"
      }
    ]
  }
}
```